`tags[0]`, the first tag of an eval case, is the grouping key for the per-case table on an extra hillclimb results page, a static HTML page built beyond `report.html`. The table is either grouped that way, with a mean for each group, or sortable. Every row is one case and lines up the scores of all variants, the versions of a Claude app tried during round-by-round improvement, with rises and falls marked.